Inference hooks, a beta feature for Claude Enterprise organizations announced on August 5, 2026, work by having the organization point Claude at its own AI security server. From then on, each governed prompt is held while that server decides on it, and the server answers with a verdict of allow or deny. The decision draws on the policies that the organization's compliance team already has.